Async tools let Claude Opus 4.8 and newer models go on working after a slow custom tool call gets a running result (`status: "running"`) on the Claude Messages API. Claude isn't held back while that call runs, so it can call a risky tool, such as a deploy or a payment, before an approval or a check has passed. Whenever a step depends on an approval or a check, enforce the dependency in the application's own code. Don't count on how Claude reads a tool result to keep the order.